**The typical MCP resource flow**

The resource flow in the Model Context Protocol (MCP) starts when a user references a document, for example by typing "@report.pdf". The application then uses its MCP client to fetch the matching resource from the MCP server, at a URI such as `docs://documents/report.pdf`. The contents that come back are included directly in the prompt sent to Claude, so the document's text arrives together with the user's message.